Startup code in a marina's berth-booking assistant parsed a home-made properties file holding an AWS region, credentials and a workspace identifier, all to reach Claude Platform on AWS. The Java developer noticed that the service's other AWS calls needed no such file.

The Claude calls don't need one either. In the Anthropic Java SDK, `AwsBackend` is the backend for Claude Platform on AWS. It is available in beta and ships in `com.anthropic:anthropic-java-aws`, which is installed alongside `anthropic-java`. `AwsBackend.fromEnv()` reads the workspace from the `ANTHROPIC_AWS_WORKSPACE_ID` environment variable, and it obtains the region and credentials from the AWS default region/credential chain.

```java
AnthropicClient client = AnthropicOkHttpClient.builder()
    .backend(AwsBackend.fromEnv())
    .build();
```

`AwsBackend.builder()` is the other way to create it. Amazon Bedrock is a separate platform with its own artifact, `anthropic-java-bedrock`, and its own backend classes.